A landscaping company owner named Devon had the paperwork side of his business mostly under control and was thinking about how to get bigger. He asked his office manager whether Claude's offering for small companies dealt only with administrative chores.

She pointed him to Claude for Small Business, a plugin for Claude Cowork. With the update that added 27 integrations with outside tools, it includes 43 workflows. According to Anthropic's announcement, those workflows take Claude "from running the back office to growing the business," so by Anthropic's description their scope extends past administration. Anthropic also said the workflows were built around what owners asked for on the spring tour.

To try it, Devon would install the plugin in Claude Cowork, run `/smb-onboard`, connect his tools, and pick a task.